A freelance developer is building a tool for a journalist who uploads one recorded interview and expects the text back from the same request, with no job to check later. The fitting call is the synchronous endpoint of the Zoom AI Services Scribe API:

```
POST https://api.zoom.us/v2/aiservices/scribe/transcribe
```

According to the Scribe API reference in the Zoom plugin for Claude, this request has two required top-level fields, `file` and `config`. Both must be present, so the developer sends `config` alongside the recording every time. The response contains four keys: `request_id`, `duration_sec`, `model` and `result`. There is no `job_id` or `state` among them; those keys belong to the batch job responses under `/aiservices/scribe/jobs`. The tool reads those four keys from the reply and shows the journalist what came back in `result`.